**Worked example: reviving and reviewing a long session in Claude Code 2.1.216**

A developer running Claude Code 2.1.216 wants to finish a refactor begun in an earlier session that she has since deleted from the agent view's list.

She types `/resume` in the agent view. Since 2.1.212, this opens a picker of past sessions that includes ones deleted from the list. She selects the refactor, and it resumes as a background session.

The conversation is long, so she runs `/context`. In 2.1.216 the command shows an explicit warning if the conversation exceeds the context window. If she then tries `/compact` and it fails, the failure displays as an error.

The refactor involves many searches and much delegation. Two limits from 2.1.212 guard against runaway loops: 200 WebSearch tool calls across the session and 200 subagent spawns per session, both by default. `CLAUDE_CODE_MAX_WEB_SEARCHES_PER_SESSION` tunes the first and `CLAUDE_CODE_MAX_SUBAGENTS_PER_SESSION` overrides the second. Running `/clear` would reset the subagent budget.

Once the edits are finished, she wants them checked. As of 2.1.215, Claude does not run the `/verify` and `/code-review` skills on its own, so she invokes them herself:

```
/verify
/code-review
```

Finally she tries `/ultrareview`, and the diff turns out to be too large. The error, improved in 2.1.216, lists the configured limits, the measured diff size and the largest contributing files, which shows her how far over the limit she is and which files account for most of it.